**What does the Orla connector in the Claude marketplace actually do?**

It opens your Orla books to Claude for reading and light bookkeeping, and nothing else. Orla is a bookkeeping service, and its connector in the Claude marketplace lets Claude see accounts and balances, transactions, budgets, net worth and who owes whom. Orla's listing sums up the scope in two short sentences: "It records and sorts. It cannot move money." Claude can therefore look through the books and keep them in order through this connector, but sending a payment is outside what it offers.